**Q: How does my C++ code get notified of incoming video frames in the Zoom Video SDK on Linux?**

Write a class that implements `IZoomVideoSDKRawDataPipeDelegate`, the callback interface of the Raw Data Pipe, which delivers uncompressed YUV420 frames. The Zoom plugin's Linux Video SDK guide, in Anthropic's knowledge-work-plugins repository, overrides two methods. `onRawDataFrameReceived(YUVRawDataI420* data)` receives each frame. `onRawDataStatusChanged(RawDataStatus status)` reports changes of state, and the value `RawData_On` signals that video started. The guide's example treats any other status as video having stopped.

```cpp
class VideoRenderer : public IZoomVideoSDKRawDataPipeDelegate {
public:
    void onRawDataFrameReceived(YUVRawDataI420* data) override {
        // Receive YUV420 frame
    }

    void onRawDataStatusChanged(RawDataStatus status) override {
        if (status == RawData_On) {
            printf("Video started\n");
        } else {
            printf("Video stopped\n");
        }
    }
};
```